**Q: We don't run Opus at all. What are my choices if Claude's reply has to match a JSON schema and I'm staying with Haiku or Sonnet?**

You have six. The feature is structured outputs: you send a JSON schema with the request, and Claude's response follows it. It is stable on the Claude API.

Two Haiku models support it:

- `claude-haiku-5-5`
- `claude-haiku-4-5-20251001`

Four Sonnet models support it:

- `claude-sonnet-4-6`
- `claude-sonnet-5`
- `claude-sonnet-5-5`
- `claude-sonnet-5-6`

Note that the Haiku 4.5 entry carries a date in its ID, while none of the Sonnet IDs do. In the Anthropic Python SDK, put your chosen ID in the `model` argument of `client.messages.parse` and your Pydantic class in `output_format`.